**Does List Bundles include Bundles that Claude Tag made on its own?**

No. The Claude Tag API leaves out Bundles that Claude Tag manages itself, such as one that it creates for a channel. A Bundle is a named set of access, for example connectors and repositories. An audit through the API calls List Bundles and then lists each Bundle's targets, meaning its attachments to Slack channels and workspaces. A managed Bundle never enters that loop, so the audit doesn't see it, and reading more pages of the list doesn't bring it in. State this omission when you report results. The Claude Tag API is a beta for Claude Enterprise organizations only.